**For the last segment of my QuickDesign video, is it true that I shouldn't use a reference image showing the subject already settled in the final pose?**

That's correct. For the closer, the final segment of a multi-segment video, the QuickDesign skill's narrative-arc reference says never to reuse a "final pose" reference image. It says always to pair an action-loaded reference with motion-verb action lines. An action-loaded reference shows the subject mid-gesture, for example pointing at something, mid-stride or with the head turning. A motion-verb line describes concrete movement, as in the reference's example: "She lowers her hand from the wall, takes a small step back, and gives a soft shrug-smile". The reference warns that a closer with the subject doing nothing in the final pose produces dead output.